When someone asks Claude to write a Lucid skill, meaning a reusable workflow skill for Lucidchart or Lucidspark, the input may be a description of the task, an example board, or instructions that already exist. Any of these can serve as the basis for building the workflow skill or making it better. In the Lucid plugin from the Claude marketplace, that job is assigned to the skill called `creating-lucid-skills`.